Before signing with a vendor that sells AI features, an operations lead at a retail chain asks a pointed question: does the vendor rely on this technology itself? For Supermetrics, which offers a Claude connector for marketing data, the answer in Anthropic's case study is yes, across the whole company. Claude Code is the engineering default, while Cowork handles internal workflows, reporting and research. When an incident hits, Supermetrics engineers go to Claude first, and it combs through metadata and logs to find what broke and where. CTO Duleepa Wijayawardhana explained the reasoning: "If we're asking marketers to trust AI with their decisions, we have to prove we trust it with ours first."